Yesterday a subscription business owner went back and forth with Claude Tag about a chart of cancellations. This morning she opens the channel and starts typing "same again, but for March" as a brand-new top-level message.

That wording suits a reply in yesterday's thread, where Claude Tag builds on what came before. A new message in the channel starts a fresh conversation, so it has to carry what Claude needs, such as the metric and the time period. She has two ways forward. She can post the short follow-up inside the existing thread, or she can write a complete new message: "@Claude chart cancellations by week for March." With the data warehouse connected, Claude runs the query and posts the chart.